**If I upload a screenshot of a site to Lovable, does it make an exact copy?**

An exact copy is not what Lovable's Claude Marketplace listing describes. The capability is called "Build from inspiration." When you see an app or website you like, you take a screenshot of it and upload the image to Lovable, the app building platform powered by Claude. Lovable then builds something inspired by what you uploaded, and you can tailor the result to your own preferences. The screenshot serves as the inspiration for the build, and it can come from either an app or a website.